Anthropic's Claude Code, Level 2 workshop expects participants to arrive comfortable with the material that Claude Code, Level 1 covers. That material is CLAUDE.md, plan mode, skills, subagents, hooks and /code-review. The knowledge can come from taking Level 1 or from the participant's own use of Claude Code.